Wider protection goes to a strong prior trademark, so a clearance triage classifies each earlier mark as generic, descriptive, suggestive, arbitrary or fanciful and notes any evidence of fame. A separate factor compares the goods or services, where identity is not the test and the question is whether consumers would expect a single source behind both. Both readings are stated in `/ip-legal:clearance`, the trademark first-pass skill in the ip-legal plugin of Anthropic's claude-for-legal repository.